**Keeping the top of the Claude lineup off the cost grid**

To learn how high quality can go without mistaking that run for a savings option, a team cutting Claude costs can test the most capable tier separately from the rest. Its price has come out above the medium-effort cell of the grid's default top row more than once, so it is a poor bet for cheapest configuration. Such a frontier tier, when there is one, becomes an extension beside the model × effort grid and is read as a quality probe. Workloads differ, and the cost-plausibility screen decides the matter for each.